The `description` of an Agent Skill is injected into Claude's system prompt, and for that reason its point of view matters: an inconsistent one can cause discovery problems. Authors should always use third person.

* Good, third person: "Processes Excel files and generates reports"
* Avoid, first person: "I can help you process Excel files"
* Avoid, second person: "You can use this to process Excel files"